A deleted-branch report for a branch that still exists can be an artifact of an old runner. In Claude Code self-hosted environments (public beta on Team and Enterprise plans), the runner is the process that executes cloud sessions on your infrastructure. Older runners also labeled unrelated failures as a deleted branch when the error output contained `couldn't find remote ref`. Upgrading lets the real failure surface with its own error. The runners affected are those older than v2.1.301.